`REVIEW.md` is a file in your repository that tunes what Code Review flags. Code Review is the Claude feature for Team and Enterprise plans that reviews GitHub pull requests. It takes the file's instructions from the base or default branch. A version of `REVIEW.md` that exists in the pull request's own changes is never used for that review.